**Is it true that one health system can burn more than 11,000 hours a year on manual chart abstraction? That figure came up in connection with Carta Healthcare and it sounds high.**

Yes, that is the figure in Anthropic's case study on Carta Healthcare. It says a single health system might need to abstract more than 22,000 surgical cases per year, spending over 11,000 hours of labor annually. Abstraction here means extracting the answers that clinical registries need from hospital documentation. According to the same case study, trained abstractors spend one hour per case on average when working manually, combing through clinical notes and documents for details buried in the electronic medical record. Complex cases can stretch to five or six hours each.